**Can my pipeline mark a task complete as soon as it parses Claude's structured JSON?**

The agent has a `run_tests` tool that I answer asynchronously.

**Answer:** Not on the JSON alone. Structured outputs work with async tools on the Claude Messages API, but Claude can end its turn while a call that you answered with `status: "running"` is still underway. That turn's JSON may come before the test outcome exists. Guard against it in one of two ways: put a field in your schema that says whether the work has finished, or look at your own record of running calls before accepting the response as final. The API doesn't report which calls are running, so your application keeps that record. When the tests finish, send their result in a new `user` message.